An engineer at a project management company has an agenda app that can be open in Zoom's main window and inside a meeting. He wants the copy in the meeting and the copy in the main window to be linked so that he can pass along an update.

The Zoom Apps SDK (`@zoom/appssdk`) has two Communication APIs. `zoomSdk.connect()` connects to other app instances, meaning the main client and the meeting. `zoomSdk.postMessage(options)` takes a `payload`. The API reference in the Zoom plugin for Claude shows them this way:

```javascript
await zoomSdk.connect();
await zoomSdk.postMessage({ payload: JSON.stringify({ type: 'update', data: {...} }) });
```

The payload is passed as a string produced by `JSON.stringify(...)`, so he wraps his update object in that call. The `{...}` marks where the agenda data goes, and `connect()` takes no arguments.